The existing-wallet check in the `tres-wallets-upload` skill (TRES Finance plugin for Claude Code) looks up which submitted wallets are already in Tres. It runs for batches of up to 200 wallets, using this GraphQL query:

```graphql
{
  internalAccount(identifier_In: ["addr1", "addr2", ...]) {
    results { id name identifier parentPlatform }
  }
}
```

Claude builds a lookup from the results with `key = identifier.toLowerCase() + "|" + parentPlatform.toUpperCase()`. When a batch has more than 200 wallets, the skill skips the API check and has a note shown in the preview.